**First time sending photos to Claude from a Swift app. Do I have to build the Claude API's image format myself when using Apple's Foundation Models framework?**

No, the package handles that conversion. With the Claude for Foundation Models Swift package (beta, OS 27 betas), you pass image content through the framework's standard session API, and the package turns it into the Claude API's image format.

Image support depends on the model. Each `ClaudeModel` declares its capabilities, meaning what it accepts, and image input is one of them. Models whose capabilities include image input declare the framework's vision capability. Claude's Vision image requirements apply to the images you send.